**Edits that passed on Claude Opus 5.5 and fail after an upgrade**

Code that alters earlier messages may have run on Claude Opus 5.5 without a thinking-signature 400, since that model only possibly returns the error while `prefix_mismatch_behavior` is unset. After a move to Claude Opus 5.6, no account is left out: resent thinking blocks are checked against the system prompt, tools and messages they were produced with. Claude Sonnet 5.6, Claude Fable 5.2 and Claude Mythos 5.2 are equally strict across all accounts. The enforcement behind the new failures is the history-editing check, also known as preserved thinking.